**Q: We've still got a mainframe full of COBOL, and I keep wondering whether an AI agent could help us get off it. Has Anthropic written about that?**

That is the very example Anthropic uses for what it calls "migration and modernization specialists." Its guide "Scaling agentic coding across your organization" (insights as of August 2025) describes these as purpose-built agents for specific technology transitions, created on agentic coding platforms like the Claude Code SDK.

The guide imagines a legacy-to-cloud agent that might understand your existing mainframe COBOL patterns and systematically convert them to containerized microservices. The agent would maintain the business logic while updating the architecture. Anthropic's wording is "might," so the example is offered as a possibility for teams to build.